**I have a `skill_id` that returns 400 on GET and appears in no list. Is the Skill gone for good, or can I bring it back?**

If all of its versions were deleted under the `skills-2025-10-02` beta, the Skill still exists. The beta allowed deleting a Skill's only version, which left a Skill with nothing current to return. In the Claude Skills API without that header, `GET /v1/skills/{skill_id}` answers with a 400 error for such a Skill, and list responses omit it.

Upload a version to the Skill and both symptoms end. If you no longer want it, deleting the Skill still works. Without the header, deleting a Skill's only version returns a 400 error, so that route to an empty Skill is closed.